Marta manages the night desk for a freight company's dispatch system. Her lead engineer slept through an alert last week, and she wants to know who gets contacted next when that happens, and how soon.

In PagerDuty, an escalation policy settles that order. The endpoint reference in the pagerduty-api skill of Anthropic's claude-tag-plugins repository explains that a policy's `escalation_rules` are evaluated in order. Each rule has `targets`, and all targets in one rule are notified simultaneously, not one after another. If the incident is still unacknowledged once `escalation_delay_in_minutes` has passed, the next rule fires.

So if Marta's first rule lists two engineers with a delay of 10, both are notified together. Ten minutes without an acknowledgement moves the incident to the second rule. She can read her policy's rules with `GET /escalation_policies/{id}`.